**Q: When I approve a Claude Enterprise spend limit increase request through the API, the member just gets whatever amount they asked for, right?**

They don't, because the request carries no requested amount. You choose the new cap and pass it on approval. With the Python SDK:

```python
client = anthropic.Anthropic()

increase_request = client.beta.organization.spend_limits.increase_requests.approve(
    "slir_01AbCdEfGhIjKlMnOpQrSt", amount="75000", suppress_notification=True
)
```

The Spend Limits API writes a per-user limit at that `amount` (minor units, so $750 in USD) and moves the request to `approved`. `suppress_notification=True` is for cases where your own system informs the requester.

To turn the request down, use the same request ID with `POST /v1/organizations/spend_limit_increase_requests/{id}/deny`. Both actions require the `write:spend_limits` scope on an Enterprise Admin API key.